Hana, a high school department head, is used to asking Claude questions. She now wants it to carry out a task in her email or files, and she is unsure how to word that kind of message.

Anthropic and its partner Andela included this skill in their webinar "Connectors: put Claude to work in the tools you use every day," scheduled for December 18, 2026. Connectors link Claude to email, calendar, files and chat and let it take action. The part called "How to ask for action" was set to teach a request with three elements: what to do, where to do it, and what the user wants to review first. For Hana, that means naming the task, naming the tool or place where it should happen, and stating which part she wants to look over beforehand.